Delegation and collaboration on Claude Fable 5 cover two abilities that multi-agent systems need. First, compared with Claude Opus 4.8, the model is significantly more dependable at dispatching parallel subagents (agents that receive a delegated piece of the work) and at sustaining them. Second, Claude Fable 5 reliably manages ongoing communication, both with subagents that run for a long time and with peer agents.